Minutes before showing a prototype to a client, a freelancer restarts her Node server and it refuses to start, and the page also crashes when it reads a field on a missing object. Both errors appear among the common issues in the Debugging Guide written for the coding agent in the archived `anthropics/riv2025-long-horizon-coding-agent-demo` repository.

For "Port already in use", the guide gives three moves: check the port, kill the process, and restart the server. The first two commands are these, where `<backend_port>` is a placeholder for the backend's port number:

```bash
lsof -i :<backend_port>
pkill -f "node server"
```

For "Cannot read property of undefined", it says to add existence checks, log the object before accessing it, and check async timing. The log shows whether the object is actually there at the moment of access.